Comparing three moving companies means finding three sets of rates, so the developer of a relocation cost estimator plans three API calls plus a fourth to merge the findings.

One Messages API request with the web search tool can cover the whole comparison. Claude determines from the prompt when to search, the API runs each search and hands over the results, and this cycle can repeat multiple times within a single request. The final response with cited sources comes at the end of Claude's turn, so that is the part to display. A Python call to `claude-opus-5-6`:

```python
import anthropic

client = anthropic.Anthropic()

response = client.messages.create(
    model="claude-opus-5-6",
    max_tokens=4096,
    messages=[{"role": "user", "content": "Compare current rates of three movers for Denver to Austin."}],
    tools=[{"type": "web_search_20250305", "name": "web_search"}],
)
print(response)
```

The application runs none of the searches itself.